**Q: Does the cookbook's brand skill come with ready-made footers or signatures?**

It has three placeholder templates. They are in REFERENCE.md of the applying-brand-guidelines skill, in Anthropic's claude-cookbooks repository, and use the fictional Acme Corporation. Bracketed items are meant to be filled in.

The email signature holds a name, title, company and tagline, phone, email and website:

```
[Name]
[Title]
Acme Corporation | Innovation Through Excellence
[Phone] | [Email]
www.acmecorp.example
```

The slide footer combines a copyright line, "Confidential" and a page number:

```
© 2025 Acme Corporation | Confidential | Page [X]
```

The report header places the logo, the document title and the page count on one line:

```
[Logo]     [Document Title]     Page [X] of [Y]
```